**Key rejected or action refused?**

When a call to the Plugins API for Claude Enterprise fails on access, first check whether the key was accepted. An omitted `x-api-key` header or an unknown key produces `401`. A known key may still be refused if it lacks the needed scope. It is refused too when it targets a member's plugin or personal marketplace to upload, switch the served version, or set a default, although deleting a member's plugin works. Those refusals come back as `403`.